**Q: Is our SSH host restriction enforced the instant Claude Desktop opens? We only set it server-side.**

Not reliably. After each launch there is a window before Claude Desktop has fetched server-managed settings. During that window, Desktop can allow any SSH host unless `sshHostAllowlist`, the managed key listing permitted hosts, is also set on the computer itself.

Claude Desktop v4.16336.0 or later narrows the gap: it also checks hosts against a copy of the server-managed list from an earlier fetch, if it has one under 30 days old. Don't depend on that copy, since users can delete or edit it. Deploy the same list to each computer through Claude Code's MDM policy or managed settings file.